A job board deletes bad listings after a Claude API check and keeps no record. Staff sense that something has shifted lately, yet nobody can say what is being removed or whether it is growing. One production practice for Claude-based moderation addresses this directly: analyze moderated content. That means tracking which types of content get flagged, in order to spot trends and find areas that could improve.

The data already exists if the prompt asks Claude for a `categories` list naming the violated unsafe categories. The board can count those values in its own Python code:

```python
from collections import Counter

flag_counts = Counter()

def record(violated_categories):
    flag_counts.update(violated_categories)
```

Comparing counts over time would show, for instance, whether `Non-Violent Crimes` flags are climbing or whether one category accounts for most removals and deserves a closer look.